`inWebinar` is the Zoom Apps SDK running context for the webinar sidebar. It is similar to `inMeeting`, the meeting sidebar context, but for webinars, and it is initially available only to the host and panelists. Here `getUserContext()` returns a role of `'host'`, `'panelist'` or `'attendee'`. The example in the partner-built Zoom plugin, in Anthropic's knowledge-work-plugins repository, branches on the attendee role to give attendees limited functionality.

```javascript
if (configResponse.runningContext === 'inWebinar') {
  const user = await zoomSdk.getUserContext();
  // role: 'host' | 'panelist' | 'attendee'
  if (user.role === 'attendee') {
    // Limited functionality for attendees
  }
}
```